**Okay, so I've got a memory store set up with Claude's beta API. How do I actually put an entry into it, and how do I see what's in there afterward?**

The entries are called memories, and the Claude Memory Stores beta API nests them under the store that holds them. Take the store's path, which includes its `{memory_store_id}`, and append `/memories`. Sending a POST to that path creates a memory, and sending a GET lists memories:

```
POST /v1/memory_stores/{memory_store_id}/memories
GET  /v1/memory_stores/{memory_store_id}/memories
```

These operations are named Create a Memory and List Memories. Because the store ID is part of both paths, you need it on hand before making either call.